**Events in the gap after a tool call**

The agent starts a deploy, a user asks for a release note, the draft arrives, and only then does the deploy's result show up. That order is possible in a Claude Managed Agents (beta) session with async tools, which let the agent respond while tools run. A client that reads the next event as the result would pair things wrongly. Since the calling thread's stream never holds more than one result for a given call, the reliable key for joining the two is the call's ID.